# How to add a status line to a Ruby agent built on Claude

A command-line agent written in Ruby can print a short line about what Claude is doing. The text comes from thinking blocks in the Messages API response, and the `display` field of `thinking` decides what those blocks contain. Two beta values suit a status line.

**Step 1: pick the kind of text.** The value `"updates"` puts summary text in progress update blocks and leaves reasoning blocks empty. The value `"titles"` puts at most one title in a progress update block and, if you stream, zero or more thinking titles in a reasoning block.

**Step 2: send the matching beta header.** Use `thinking-display-updates-2026-08-18` for `"updates"` and `thinking-display-titles-2026-12-01` for `"titles"`.

**Step 3: write the parameter.** A plain Ruby hash uses the key `display:`.

```ruby
def thinking_for(streaming)
  { type: "adaptive", display: streaming ? "titles" : "updates" }
end
```

If you build the value with the typed Ruby class instead, the field is spelled `display_`.

**Step 4: switch freely.** The helper can return a different value on each request. Changing `display` has no effect on what Claude generates, on billing or on the signature. Remember that each value needs its own header.

**Step 5: plan for an empty line.** A streamed reasoning block may hold zero titles, and when Claude skips thinking there is no block at all, whichever value was sent.

**Step 6: keep `display` off the types that reject it.** With `"disabled"` or `"between_tools"`, including `display` returns a 400 error, so omit the key for those types.